**How do I narrow user activity to certain people or groups?**

*New to this API. If I add several filters, do they all have to match, or just one?*

That depends on the dimension. The Claude API's List User Activity endpoint (`GET /v1/organizations/analytics/users`, Claude Enterprise plan, `read:analytics` scope) takes `filter[]` entries written as `dimension:value`, up to 100 of them. Entries that share a dimension combine with OR, and entries across different dimensions combine with AND. This request matches either of two users, provided they held the RBAC (role-based access control) group:

```
GET /v1/organizations/analytics/users?date=2026-02-10&filter[]=user_id:{id1}&filter[]=user_id:{id2}&filter[]=rbac_group_id:{id}
```

The supported dimensions are `project_id` (a chat project), `rbac_group_id` and `user_id`; any other returns 400. A `project_id` filter can't be paired with an `rbac_group_id` filter.